A CI pipeline can keep Claude Managed Agents resources in step with a repository. The team stores its agent definitions and its environments (templates for provisioning containers) as files under version control, and a pipeline step performs the sync; running the same step manually works too. This file-based workflow is the recommended one because agents and environments are relatively static. The command that does the syncing comes from the `ant` CLI and is `ant apply`.